Capping a Claude Managed Agents deployment at $5, as the Field monitor quickstart does, means writing the figure as the quoted string `"500"`, since the value is expressed in cents. It goes in `amount`, beside `currency: USD`, inside `max_list_cost`. That object belongs to the deployment's `budget` block, which is of `type: limit`.

```yaml
budget:
  type: limit
  max_list_cost:
    currency: USD
    amount: "500"   # cents: $5
```